`needsClarification` is the array of follow-up questions in a `RouteDecision` from the example `zoom-general` router of the partner-built Zoom plugin (anthropics/knowledge-work-plugins). The router fills it in two cases: when the MCP and REST signals both fire, and when the primary skill falls back to `zoom-general`. Outside those cases the array stays empty.

```ts
const needsClarification: string[] = [];
if (signals.mcp && signals.restApi) {
  needsClarification.push('Do you want deterministic REST API automation, AI-agent MCP tooling, or a hybrid of both?');
}
if (primarySkill === 'zoom-general') {
  needsClarification.push('Do you need SDK embed behavior, API resource automation, or event ingestion?');
}
```